A board game publisher is porting its Slack admin utility from Python to C#, while a sister team maintains a PHP version. The utility must show what actually applies to Claude in a channel, including values passed down from above, and the developer needs the option's name in each language.

In the Claude Tag API, a beta for Claude Enterprise organizations only, the option is `include_inherited`. When it is `true`, reading a channel returns the settings in effect there, combined from the channel, its workspace and the Slack defaults (organization-wide values set in claude.ai). The Python call looks like this:

```python
import anthropic

client = anthropic.Anthropic()

channel = client.beta.organization.claude_tag.slack_channels.retrieve(
    "slch_011CZkZmRt4vNq8sHbYw2KdX",
    include_inherited=True,
)
```

C# and Go name it `IncludeInherited`, with a capital I. Java and PHP name it `includeInherited`.